A coordinator on self-hosted Claude Managed Agents is an agent whose sessions use another agent as a subagent, listed in the session's `agent.multiagent` field (`Agent.Multiagent` in C# and Go). Pausing the subagent doesn't pause the coordinator's session, and it gives no protection to the coordinator's files in `/workspace`. A coordinator needs its own pause request. Its sessions also don't appear in the list of the subagent's sessions.